**Porting note: moving a Claude Managed Agents client to Amazon Bedrock or a self-hosted server**

A client for custom tools (tools that your application executes) depends on one field of each `agent.custom_tool_use` event: `evaluated_permission`. The client executes a call when that field is `allow`, or when it is `ask` and the client has approved through `user.tool_confirmation`. Denied calls are left alone, with neither execution nor a `user.custom_tool_result`.

On Amazon Bedrock and on a self-hosted Claude Managed Agents server, the field is missing from an agent's events when none of that agent's custom tools sets `permission_policy`. Setting it on at least one custom tool of the agent is enough:

```json
{
  "type": "custom",
  "name": "lookup_timetable",
  "description": "Read the train timetable for a station. Changes nothing.",
  "input_schema": {
    "type": "object",
    "properties": { "station": { "type": "string" } },
    "required": ["station"]
  },
  "permission_policy": { "type": "auto" }
}
```

Two properties of agent updates matter when you apply this change.

First, an update replaces `tools` as a whole. Suppose the same agent has a `book_seat` tool set to `always_ask`. If the update lists `book_seat` without its `permission_policy`, the tool drops to the default, `always_allow`, and nothing warns you. Each update that sends a tool has to restate its `auto` or `always_ask` policy.

Second, reading the agent back can return fields and default values that you never sent. A porting script that compares the entire read with your local definition may see differences that are not yours. To decide whether an update is needed, limit the comparison to the fields that you set.